**Q: Setting up the scVI model: what do I call first, and what do the constructor arguments mean?**

Register the data first, then create the model. The scRNA-seq integration reference in the scvi-tools skill of Anthropic's bio-research plugin shows both calls:

```python
scvi.model.SCVI.setup_anndata(
    adata,
    layer="counts",
    batch_key="batch"
)

model = scvi.model.SCVI(
    adata,
    n_latent=30,
    n_layers=2,
    gene_likelihood="nb"
)
```

The `setup_anndata` call registers `adata` with scVI, pointing it to the raw counts in the `counts` layer and to the `batch` annotation. In the constructor, `n_latent` is the number of latent dimensions (30 in this example) and `n_layers` is the encoder/decoder depth (2 here). The `gene_likelihood` argument is set to `"nb"`, which stands for negative binomial, and the reference names `"zinb"` as the alternative.